**`compact_before_next_turn()` in the Anthropic Python SDK**

`compact_before_next_turn()` is a compaction method on the tool runner of the Anthropic Python SDK, added in version 1.7.0 on 2026-09-18. It arrived three days after the API-level compaction support in version 1.6.0 (2026-09-15), which added a compaction parameter and signed compaction blocks as a beta feature.